A podcast network's scheduling agent finishes its turn without ever touching the calendar MCP server, although the server is declared on the agent. The developer suspects that the connection failed at the start.

The agent authenticates with a workload authorization grant, the beta Claude Managed Agents feature (available by request) in which Anthropic signs a short-lived grant and trades it for an access token. When that process fails while the session is connecting to the server, the turn doesn't stop. It carries on without the server's tools, and the session emits a `session.error` event.

The error type in that event narrows down the cause:

- `mcp_authentication_failed_error` means the grant or the token was refused.
- `mcp_connection_failed_error` means the token endpoint was unavailable.

Once the cause is addressed, the developer can retry by sending the session another message, though Anthropic backs off for a time after a refused grant.